"Start at the top of your difficulty range" is Anthropic's advice for adopting Claude Fable 5. In practice it means choosing a task harder than anything you would have handed to an earlier model. Claude Fable 5 is then asked to do three things with it: scope the work, ask clarifying questions, and carry it out. Limiting a trial to simpler workloads tends to undersell the model's capability range, although Claude Fable 5 performs reliably on straightforward tasks too.